Before spending an evening on setup, Priya, a graduate student in geology, wants a checklist of what it takes to let Claude read the journal she keeps on her Linux desktop.

For the solstone connector, which lets Claude work from a journal kept in the solstone personal journal platform, the list has two items. The first is the solstone journal itself on a Mac, Windows or Linux computer, so her desktop qualifies. The second is solstone.me, a paid service that gives the journal an address Claude can reach. The journal is kept on her own computer, and that address is how Claude gets to it. If Priya already reaches her journal another way, the setup guide on support.solstone.app covers both approaches: using solstone.me and using another route.